A regional marketing lead at a software company wants to know whether anyone has written up a real case of a marketer using an AI coding tool to keep salespeople informed, without a generic newsletter. Anthropic published one on August 24, 2026: "How an Anthropic field marketer uses Claude Code to send weekly personalized updates to every sales rep." The author is Adam Ward, a field marketer on Anthropic's marketing team. In it he describes using Claude Code to turn one weekly sales report into a personalized Monday briefing for every account executive (AE) he supports. The article walks through the problem he started with, how he briefed Claude, the data he connected, the rules he added from feedback, and how the briefing spread to other teams. Its listed reading time is 10 minutes.